For Claude Models on Google Cloud (Anthropic managed), which is the Claude API run by Anthropic with access and billing handled by Google Cloud, customers who already hold a discount have a task that comes ahead of the first setup step. They should contact their account representative, at either Anthropic or Google Cloud, before starting. The reason for the order is that discounts can't be applied to past usage.